A museum is building an audio-guide assistant that answers visitor questions from exhibit notes. The developer puts the curator's name and the gallery number in each document's `context` field, then wonders why no answer ever points to those details as a supporting passage.

This is how citations in the Claude API's Messages API behave. Citations are pointers from Claude's claims to passages in documents you supply, and they draw only on the text inside a `document` block's `source`. The optional `title` and `context` fields reach the model, but they are not used as cited content. If visitors should see a passage backing "Gallery 4", that sentence belongs in `source`, as in this JSON block:

```json
{
  "type": "document",
  "source": {
    "type": "text",
    "media_type": "text/plain",
    "data": "The vase is displayed in Gallery 4."
  },
  "title": "Vase notes",
  "context": "Written by the ceramics curator.",
  "citations": { "enabled": true }
}
```